Amara leads digital channels at a regional utility. Her automated assistant treats every message as if it were the first, and customers give up after repeating themselves. She is curious whether practitioners believe newer models change the picture or only polish it.

Michael Griffiths, a Senior Director of Data Science, gave his opinion on Anthropic's customer support solutions page: "Claude fundamentally changes what's possible in automated customer care." He grounded that in one ability: "The ability to have nuanced, context-aware conversations through secure enterprise channels opens up entirely new possibilities for how companies and customers interact." Context-aware conversation, in which replies take account of the surrounding situation, is what Amara's assistant lacks. Griffiths pairs it with the setting of secure enterprise channels. The statement is his view, published by Anthropic as a customer testimonial about Claude.